**What happens if I append a note to my tool results while a server tool call is still pending?**

*I always add a line of guidance after the results, and it has worked so far.*

It works until a response mixes tool kinds. A Claude API response can contain a client `tool_use` block together with a `server_tool_use` block that has no result block yet, which means the server call is unfinished. Text placed after your `tool_result` blocks in that situation ends the turn early. If Claude called the server tool directly, the request then fails with a 400 error that names the unresolved server tool.

Reply with only the `tool_result` blocks and keep the same `tools` array. For a directly called server tool, the API runs it on that request, and the next response begins with its result block.